An IT administrator, Deepak, hears that product managers are pushing wireframes from Claude straight into Miro. Before he writes the internal guide, he wants to describe what happens after someone clicks the button.

In Claude Desktop on third-party (3P) 20.10192.0 or later, sending a design to another app starts with **Export** and **Send to**. Once the user picks an app and confirms, Claude Desktop hands Claude the design as a file, either in the chat or task beside the design or in a new task. Claude reads that file and builds a copy in the other app by calling the tools of that app's connector.

So the design's content travels to two places: the organization's inference provider and, through the connector, the other app. The tool permissions that Deepak set for the Miro connector apply to every one of those calls.